**The `name` and `description` fields of SKILL.md**

`name` and `description`, the two required fields in the YAML frontmatter of a skill's SKILL.md file, determine when Claude will use the skill. For that reason the skill-creator guide in the plugin-dev plugin (anthropics/claude-plugins-official) advises authors to be specific about what the skill does and when to use it. It also asks for the third person: "This skill should be used when..." instead of "Use this skill when...".